**Q: Am I right that `anthropic_beta_plugin_marketplaces` has no required arguments in its schema?**

Yes. In the Anthropic Terraform provider, the `anthropic_beta_plugin_marketplaces` data source marks all five of its arguments as optional: `betas`, `max_items`, `organization_id`, `owner_type` and `source`. You can leave the block empty or set only the arguments you want:

```hcl
data "anthropic_beta_plugin_marketplaces" "example" {
  owner_type = "organization"
  source     = "manual"
}
```

One condition depends on your credentials rather than on the schema. A key that has no organization of its own must always pass `organization_id`, even though the argument is listed as optional. The results come back in the read-only `items` list.